**The certainty exception in `<investigate_before_answering>`**

The `<investigate_before_answering>` sample prompt from Anthropic closes with a rule that carries one exception:

```text
Never make any claims about code
before investigating unless you are certain of the correct answer - give grounded and
hallucination-free answers.
```

Claims about code must wait for investigation, except when Claude is certain it has the right answer. The prompt is reinforcement rather than a repair: current Claude models, including Claude 4.6 and later and Claude Haiku 4.5, are already less prone to hallucination and base their answers on the code.